**Does the grading pilot need its own file format?** It's five cases in `/claude-api build-eval`, so I assumed a quick pasted summary would do.

The pilot uses the same on-disk shape as the full eval run of your Claude app, and a summary isn't how it gets reviewed. Pilot cases are written to the baseline directory of the flow:

```
.claude/hillclimb/<flow>/baseline/
  results.jsonl
  traces/<id>_rep0.json
```

`results.jsonl` holds the result rows, and the files in `traces/` hold each case's exchange. Run the report builder on the flow directory to produce `report.html`, then hand that file to whoever approves the grading method. The review happens there.